`could not read context source` is a log line from a runner in a Claude Code self-hosted environment (public beta on Team and Enterprise plans). It means the git host kept answering HTTP `429`, or a wrapper installed as `git` kept exiting `75`, and the runner skipped that repository. On a runner with no `checkout` lifecycle hook, a repository can be skipped this way when the session only reads from it and it isn't first among the session's repositories. Before v2.1.311, the same condition failed the session start.